An engineering director is wary of letting an agent both write code and comment on pull requests. Her question is simple: could it wave its own work through, and would anyone be able to reconstruct what happened afterwards?

Anthropic's AI-native SDLC playbook (Louis Claxton, August 21, 2026) says that putting Claude in the PR review loop preserves separation of duties, because the agent that wrote the code has no way to approve it. Approval comes from a human through branch protection, which still requires a code owner's sign-off, and that person is informed by the review findings. Findings do not approve or block a PR on their own.

On the record-keeping question, the playbook says findings, fixes, ratings and approvals are all logged in the PR history. The pull request itself therefore serves as the audit record, and the policy in REVIEW.md is applied to every PR.